Fleet management is Spotify's name for infrastructure it built to apply mutations, meaning code changes, to its entire code base, which lives in thousands of repositories. Niklas Gustavsson, Chief Architect and VP of Engineering, described it in his Office Hours interview with Boris Cherny. It was designed to replace the earlier practice, in which Spotify sent a migration description or tutorial to all teams and asked each one to migrate its components manually.